# Platform comparison: one image-based Agent Skill on claude.ai and the Claude API

A developer wants an Agent Skill that inspects the layout of insurance-quote PDF forms and plans to offer it in two places. The design relies on visual analysis: when an input can be rendered as images, Claude's vision capabilities help it analyze layouts and structures. The instructions in `SKILL.md` are short:

````markdown
1. Convert PDF to images:
   ```bash
   python scripts/pdf_to_images.py form.pdf
   ```

2. Analyze each page image to identify form fields
````

Writing `pdf_to_images.py` is the developer's own job, so the developer also chooses the packages it imports. That choice is where the two platforms diverge.

| Capability | claude.ai | Claude API |
|---|---|---|
| Filesystem access, bash commands, code execution | Yes | Yes |
| Install packages at runtime | From npm and PyPI | No |
| Pull from GitHub repositories | Yes | No, because there is no network access |

The first row reflects the shared foundation. Skills run in a code execution environment where Claude can reach files, issue bash commands, and execute code, and it walks the Skill's directory like an ordinary filesystem to find `scripts/pdf_to_images.py`.

The other rows are platform-specific. A missing library can be installed from PyPI while the Skill runs on claude.ai. Through the Claude API, that recovery is unavailable, since the environment can neither reach the network nor install packages at runtime.

The developer therefore takes two steps before writing the conversion script: listing the required packages in `SKILL.md`, and confirming in the code execution tool documentation that each one is available.